Up to 128k tokens of output per request and a 1M token context window are the two size figures to plan around when sending long inputs or asking for long responses through the Messages API. The 1M token window is the default, and the 128k ceiling applies to each request. These numbers belong to Claude Fable 5.2, and Claude Mythos 5.2 has them in common with it.